**Q: I'm using the Zoom plugin for Claude to build a Windows app on the Zoom Video SDK. Does it point to any working example projects, and where do they live?**

A: It does. The Zoom plugin, found in the partner-built section of Anthropic's knowledge-work-plugins repository on GitHub, has a Video SDK skill for Windows that includes a reference guide to Zoom's official Windows sample applications. The guide names the official repository for those samples as https://github.com/zoom/videosdk-windows-rawdata-sample. It lists each sample with a short description and its key features, from VSDK_SkeletonDemo, a minimal session join, to VSDK_DuilibDemo2, a complete GUI application. It also recommends an order in which to study them and groups them by category.